**Claude.ai problem, nothing to do with MCP. File it in anthropics/claude-ai-mcp or somewhere else?**

Somewhere else: support.anthropic.com. The anthropics/claude-ai-mcp repository on GitHub exists for MCP (Model Context Protocol) integration in Claude.ai, covering matters such as connecting MCP servers, session management, protocol support, tool handling and authentication tokens for those servers. General Claude.ai issues that don't involve MCP are named as outside its scope, and the repository sends them to https://support.anthropic.com. Its Issues are meant for bugs with MCP servers or integrations and for requesting new features or improvements.